After a refactor, Sofia's TypeScript agent still follows the repository's guidelines but has stopped following the preferences she keeps in `~/.claude/CLAUDE.md`. The diff shows that a teammate added `settingSources: ["project"]` to the Claude Agent SDK options.

With default `query()` options, the SDK enables both the `'project'` and `'user'` setting sources, so CLAUDE.md files, which hold persistent context and instructions, load automatically. Once `settingSources` (or `setting_sources` in Python) is set explicitly, it has to include every source whose file is needed. Her home-directory file belongs to `'user'`, while `'project'` covers `CLAUDE.md` or `.claude/CLAUDE.md` in the working directory. The fix is to list both:

```typescript
options: {
  settingSources: ["project", "user"]
}
```

Removing the option would also restore the default. An empty `settingSources` array loads no CLAUDE.md at all.